**Issuer, Audience and Subject prefix in Claude Tag AWS tokens**

Three values describe the identity tokens Claude Tag uses to sign in to AWS. The Issuer is `https://identity.anthropic.com/agents`. The Audience is `sts.amazonaws.com`, which every organization shares and which therefore cannot identify yours. The Subject prefix is `wimse://identity.anthropic.com/org/<your organization ID>/agent/`; each token's subject begins with it and finishes with the ID of one agent, Claude's identity in one Slack channel. The IAM role's trust policy must require this prefix at a minimum.